**We have several Einstein Bots to move to Agentforce. I assume the Agentforce ADLC plugin only writes a spec for each bot and leaves the rest to us?**

It goes further than that. The `agentforce-bot-upgrade` skill in the Agentforce ADLC plugin, listed in the Claude marketplace, upgrades Einstein Bots into Agentforce agents end-to-end in a single pass. Generating an Agent Spec for each bot is one of the steps it orchestrates, but not the only one. It also reconciles planners across the bots and brings in `agentforce-generate`, the plugin's skill for building agents with Agentforce Agent Script, for the authoring step.